**Q: I've had `DO_NOT_TRACK` set for ages. Our Owner says we're about to require trusted devices for Claude Code, and a colleague told me I'll have to unset it to keep using Remote Control. Did she get that right?**

Yes, your colleague is correct. Once your organization requires trusted devices, a member who has `DO_NOT_TRACK` set needs to unset it to use Remote Control in Claude Code. The same holds for `DISABLE_TELEMETRY`, so check for that one as well. The requirement comes from Trusted Devices, a beta feature for Team and Enterprise plans announced by Anthropic on June 25, 2026. With it on, you also have to verify your device before viewing or steering local Claude Code sessions remotely.